Twenty is the most iterations that an outcome, a deliverable graded against a rubric, can be given in Claude Managed Agents (beta), and 3 is what it gets by default. A developer who wants five rounds of grading and revision has to say so explicitly. The setting is the optional `max_iterations` field of the `user.define_outcome` event, shown here with the TypeScript SDK and a rubric string named `STARTER_RUBRIC`.

```typescript
await client.beta.sessions.events.send(session.id, {
  events: [
    {
      type: "user.define_outcome",
      description: "Write a competitor-pricing report as report.md",
      rubric: { type: "text", content: STARTER_RUBRIC },
      max_iterations: 5,
    },
  ],
});
```